An agency strategist keeps her competitor research sorted by market and wonders who decides where a newly added brand gets filed. She adds brands to Spy Brands, the competitor ad library of the QuickDesign CLI (`@quickdesign/cli`), with `quickdesign spy add`.

By default, the decision is made during the add. QuickDesign's backend, the BFF, asks Claude Opus 4.6 to choose the most specific category for the brand from a set of 20 seeded labels. The response includes a `suggestedCategory` field.

When she already knows which category she wants, she can override the model's choice with the `--category` flag, which accepts either a category slug or a UUID:

```bash
quickdesign spy add <facebook-input> --category <slug-or-uuid> --human
```

Without the flag, the category comes from Claude Opus 4.6's pick among those 20 labels.